`terraform init` stops while trying `hashicorp/anthropic`, a name that nobody on the hotel-concierge team ever typed. Their root configuration names the right provider. What changed is that a colleague added a child module that defines the concierge's Claude agents.

The Anthropic Terraform provider (in beta) has to be declared in every module that uses it. When a module lacks its own `required_providers` entry, `terraform init` tries `hashicorp/anthropic` instead of `anthropics/anthropic` and stops. The fix goes in the child module:

```hcl
terraform {
  required_providers {
    anthropic = {
      source = "anthropics/anthropic"
    }
  }
}
```

The child module's entry has no `version` line. The version constraint belongs in the root module, which keeps both `source` and `version`.